Kwame writes tooling for a game studio. His sync job fetches the first batch of Workspace members, repeats the same request hoping for the second batch, and gets the same people again.

The request needs a cursor, which is an ID that marks a position in the list. On the Claude API's List Workspace Members endpoint (a beta organization endpoint), the optional string query parameter `after_id` plays that role for moving forward. Given an object's ID, the endpoint answers with the page of results that comes immediately after that object. Kwame takes the `last_id` value from the response he already has, saves it as `LAST_ID`, and sends it along:

```bash
curl "https://api.anthropic.com/v1/organizations/workspaces/$WORKSPACE_ID/members?after_id=$LAST_ID" \
    -H 'anthropic-version: 2026-10-21' \
    -H "Authorization: Bearer $ANTHROPIC_API_KEY"
```

The reply holds the batch that follows the first one.